A newly promoted tech lead wants automated reviews of her team's pull requests to look for the same things every time and to separate serious problems from style quibbles. In Anthropic's AI-native SDLC playbook, writing that policy is the tech lead's job, and it lives in REVIEW.md at the repo root. The file is divided into the passes the organization cares about: bugs and logical errors; security and vulnerabilities; and compliance against spec.md (the spec), plan.md (the implementation plan) and design principles. It also defines what counts as Important versus a Nit, and what to skip. The playbook's example includes these lines:

```markdown
## What Important means here
Reserve Important for findings that would break behavior, leak data
or breach a policy. Style and naming are nits.

## Do not report
Generated files under src/gen/ and anything CI already enforces.
```